**Oops, I invited the wrong person to our Claude Enterprise org. If I delete the invite, does that undo things even if they've already clicked it?**

That depends on the invite's state. `DELETE /v1/organizations/invites/{invite_id}` in the Admin API withdraws an invite that is still `pending`, and the link in the invitation email stops working. If the person already accepted, the invite is `accepted` and the call returns 400. In that case remove the member instead. An `expired` invite can't be withdrawn either and also gives a 400.

In the Python SDK:

```python
client = anthropic.Anthropic()

deleted_invite = client.organization.invites.delete("invite_01QrStUvWxYzAbCdEfGhIj")

print(f"id: {deleted_invite.id}")
```

Your Enterprise Admin API key must have `write:members`.